Each morning, a ski-resort concierge on Claude Fable 5.1 writes today's date and the open lifts into its lift-status tool's description. Guests who continue yesterday's chat hit `tool_schema_changed`, a preserved-thinking break on the Claude API: the tool name is the same but its text differs, so earlier `thinking` blocks fail the prefix check, which requires an unchanged conversation before them.

A date, a refreshed token, a live listing or a version inside a description all trigger it. The developer should freeze each tool's text for the conversation, storing the definitions and replaying them as sent.

When the text truly has to change mid-conversation, the route depends on a beta. Under `inline-tools-2026-09-15`, the app appends a `tool_addition` carrying the new definition. Without that beta, no append-only form expresses a same-name change, and the changed text must be offered under a new tool name.